**yolo (skill in the Ultralytics YOLO plugin)**

The `yolo` skill is the broad entry in the Ultralytics YOLO plugin for Claude. Its marketplace description says to use it for "ANY task" involving Ultralytics Platform, the `ultralytics` Python package, the `yolo` CLI or YOLO model weights, which are `.pt` files. The description goes on to name dataset annotation, training, validation, prediction, tracking, export and deployment as tasks in its scope.